While updating an internal wiki, documentation writer Aiko follows a link from an example project to Zoom's chat documentation and finds that its address differs from the pages her colleagues use. The Rivet SDK skill in the partner-built Zoom plugin for Claude recorded this kind of mismatch among its drift notes, the places where Zoom Rivet materials have moved apart over time. According to the skill, some Rivet docs and samples reference older Team Chat documentation paths containing `team-chat-apps`, while current docs may use updated routing.

The wording is conditional: only some docs and samples carry the older path, and current docs may route differently. Aiko can search her wiki for `team-chat-apps`, treat each match as possibly outdated, and confirm it against the current Zoom documentation before she publishes the link again.